**Pairing session: the user asks a running Claude agent for more**

Two engineers are watching a research agent built on Claude Opus 5.6. It uses a task budget, the Messages API beta setting that gives Claude an advisory token allowance for an entire agentic loop.

**Junior:** The user just doubled the scope. Do we restart with a bigger budget?

**Senior:** There's no need. Put a new `task_budget` in the top-level `output_config` on the next request. Our Go service calls those `TaskBudget` and `OutputConfig`, as C# does, and Java and PHP use `taskBudget` and `outputConfig`. The budget is part of the rendered prompt, so prompt cache entries made under the old value won't match.

**Junior:** What if we leave the budget as it is?

**Senior:** When a budget is clearly too small for the job, Opus 5.6 might decline, shrink the scope sharply, or hand back a partial result. If we see that, raising the budget comes before debugging anything else.

**Junior:** The thinking also seemed to get shorter late in the run.

**Senior:** That's expected. Thinking tokens count against the budget, so adaptive thinking, where the model determines how much to think, scales down as the budget depletes.

**Junior:** If the budget goes to 300,000, does `max_tokens` have to match?

**Senior:** No, they're independent. `max_tokens` is a hard cap on what one request generates, and the budget is advisory and spans every request in the loop. Either can be the larger number.

**Junior:** So `max_tokens` can stay at 4096?

**Senior:** Not at our settings. We run at `max` effort, and at `max` or `xhigh` it should be at least 64k, which leaves the model room to think and act on each request.